The quoting spreadsheet at a small software agency has one cell labeled "reused prompt text: 10% of input price," applied to every Claude model. A client's event-ticketing assistant is moving from Claude Opus 4.7 to Claude Opus 5.6, and the estimate for it comes out too high.

The cell describes prompt caching reads, and that rate differs by model. A cache read costs 10% of the base input price on Claude Opus 4.7 ($0.50 against $5 per million tokens) and on other models outside two exception groups:

- **5%:** Claude Opus 5.6, Claude Opus 5.5, Claude Sonnet 5.6 and Claude Sonnet 5.5
- **2.5%:** Claude Fable 5.2, Claude Mythos 5.2, Claude Fable 5.1 and Claude Mythos 5.1

With Claude Opus 5.6's $4 base input price, 5% gives $0.20 per million tokens, where the spreadsheet showed $0.40. The agency needs one percentage per model.